**Moving a running conversation to a newer model without losing its reasoning**

Suppose an application began a chat on Claude Opus 5 or Claude Fable 5 and wants a newer model to continue it with the earlier reasoning available. Switching the request's `model` to Claude Fable 5.1 and replaying the existing history through the Claude API is enough. Those earlier `thinking` blocks are among the ones Claude Fable 5.1 can read, so none is removed, and they add to the input token count because the model receives them. An empty list in `input_transformations` is the sign that the upgrade left every block in place.